**One federation rule, staging and production workspaces. How does each service pick which workspace its Claude token is for?**

Each service names the workspace in its Workload Identity Federation exchange, using the workspace's `wrkspc_...` ID. Where you put the ID depends on the client:

- **Anthropic SDK**: set the `ANTHROPIC_WORKSPACE_ID` environment variable.
- **Raw request**: include the `workspace_id` field in the body of `POST /v1/oauth/token`.
- **`ant` CLI**: set `workspace_id` in a federation profile, then set `ANTHROPIC_PROFILE` to that profile's name.

Naming it is mandatory when the rule is enabled for more than one workspace or for all of them. A request that omits it gets `401 authentication_error`, and the Claude Console's authentication history shows the reason `workspace_id_required`.